To free a slot for a new tester, the developer of a chess-coaching app takes an old volunteer off the list of people allowed to try its Claude account login. She then assumes that the tokens her back end stored for him went dead the moment she saved.

That assumption isn't safe. While a Sign in with Claude OAuth app is in testing, the **Test users** list on its **Settings** tab in the Claude Console decides who can sign in. After you remove an address, though, tokens that your app already holds for that person might work until they expire.

A new sign-in attempt is another matter: someone who isn't on the list sees a message that the app is in testing, and the app receives `access_denied` if they return to it. Sign in with Claude is in beta, and behavior can change.